During long reasoning, an interface can show a one-line description of Claude's current step, such as "Outlining the bulk copy and change capture step." Lines like that come from a Claude Messages API feature that is still in beta and limited to select models, so each streamed request opts in separately by sending a beta header. Asking for the `"titles"` display value without that header produces a 400 error. The feature is called thinking titles, and its header is `thinking-display-titles-2026-12-01`.